An Admin or Owner who would rather compare contributors or daily output by lines of code than by number of pull requests can switch what the chart counts. On either the "Leaderboard" or the "PRs with Claude Code" chart of the Claude Code analytics dashboard, the control for this is the "Lines of code" view. It applies on Team and Enterprise plans with the public beta contribution metrics turned on.